Before a release, a frontend developer named Marcus wants to know which of his UI components have no tests. He has been opening each file in the folder and comparing it by hand against the test list.

Claude Code can look at the whole folder through an @-mention, which means typing `@` followed by a path in the prompt to point Claude at it. An @-mention works on a directory as well as on a single file, so Marcus can ask one question about everything in the folder:

```
Which components in @src/components/ are missing tests?
```

The same syntax targets an individual file when the problem sits in one place. If one of his tests fails only some of the time, he can write:

```
The test in @tests/scheduler.test.ts is flaky — figure out why.
```